A wholesale grocer uses self-hosted Claude Managed Agents to place supplier reorders. After swapping in a restored database, the operator plans to start the server, look around, and switch off any automatic jobs later. He expects nothing to happen until a client sends a request.

Whether that is safe depends on the release that produced the backup. A backup taken on 0.20.0 or later can hold work that restarts as soon as a server does. Scheduled deployments run on the schedules saved in the backup, and dynamic workflow runs that were open at backup time resume and can repeat their actions.

For such a backup, stop this work before starting the server. Pause the scheduled deployments with a SQL update on the `deployments` table, and end unwanted runs with `cma-server sched`. If the backup comes from a release earlier than 0.20.0, skip the step.